Residents of an apartment complex got a building-wide text message that no property manager had reviewed. The agent behind the management company's assistant had called `send_tenant_notice`, a function the company's developer wrote in C#, and nothing asked for a sign-off first.

That is the default in Claude Managed Agents (beta, under `client.Beta` in the C# SDK). A custom tool, meaning one whose code the developer's application runs, executes with no approval step unless it carries a permission policy of its own. The developer had assumed a pause would happen and had left the tool's policy unset.

To change this, set the `PermissionPolicy` property on the `BetaManagedAgentsCustomToolParams` object that defines `send_tenant_notice`. The rule applies tool by tool: any other custom tool defined without its own `PermissionPolicy`, such as one that logs repair requests, continues to run unapproved.